`/v1/messages` is the endpoint to which the data handling terms of context editing apply, specifically when a request to it includes `context_management`. Context editing is the Claude Platform beta feature that clears tool results or thinking blocks from the history before Claude receives the prompt. For those requests, the terms are as follows:

- Zero data retention: eligible, with restrictions applying to Covered Models.
- HIPAA: not eligible.